A front-end developer named Mei is adding a member table to her company's admin dashboard. Moving forward works, but to go back one screen her code restarts from the top of the list and skips ahead again, which wastes requests.

List Workspace Members, a beta organization endpoint of the Claude API, can page backward directly. Its optional `before_id` query parameter is a string containing an object's ID, used as a pagination cursor, meaning a marker of position in the list. When `before_id` is present, the response is the page of results sitting immediately before that object. Mei passes the `first_id` of the page currently on screen, stored as `FIRST_ID`:

```bash
curl "https://api.anthropic.com/v1/organizations/workspaces/$WORKSPACE_ID/members?before_id=$FIRST_ID" \
    -H 'anthropic-version: 2026-10-21' \
    -H "Authorization: Bearer $ANTHROPIC_API_KEY"
```

One request now returns the earlier screen.